**Displaying a summary of tool usage (TypeScript Agent SDK)**

To show a summary of the tool usage in a conversation, filter the TypeScript Agent SDK's message stream for the type `"tool_use_summary"`. Such a message supplies the text in `summary` and a string array in `preceding_tool_use_ids`, along with `uuid` and `session_id`. The SDK names this message type `SDKToolUseSummaryMessage`.

```typescript
import { query } from "@anthropic-ai/claude-agent-sdk";

for await (const message of query({ prompt: "Hello" })) {
  if (message.type === "tool_use_summary") {
    console.log(message.summary, message.preceding_tool_use_ids);
  }
}
```